**Choose a different folder, after a Claude Desktop on 3P copy**

**Choose a different folder** is the menu item that a user selects to pick a project's folders again after an administrator copies their Claude Desktop on third-party (3P) data to a new device. In each project used from Chat, the user:

1. Clicks **Add** next to **Folder**.
2. Selects **Choose a different folder**. If the menu shows **Choose a folder** instead, they select that first.
3. Selects the same folders again.
4. Starts a new conversation in the project.